A developer at a furniture retailer, Hana, wants Claude to check stock levels and look up supplier records. So far she has pasted exports into prompts by hand and written one-off glue code for each system, each with its own message shape.

The Model Context Protocol (MCP) addresses this need. MCP enables language models like Claude to interact with external tools and data sources through standardized protocols, transports, and message formats. A transport is the channel that carries messages between an MCP client and an MCP server, such as STDIO or StreamableHTTP, and the messages themselves are JSON. Hana can put her inventory tool and supplier data behind an MCP server that speaks this standard format. The Claude Academy course "Model Context Protocol: Advanced topics" teaches the technical implementation of such servers and clients.